`client.beta.organization.claude_tag.bundles.update` takes the `capp_` ID of a Claude Tag Bundle (a named set of access for Claude in Slack) and an `instructions` string, which replaces the existing text. The new text has to follow the rules for Bundle instructions, and it reaches only sessions that start after the update. The method is part of the beta Claude Tag API for Claude Enterprise organizations, shown here in the Python SDK:

```python
client = anthropic.Anthropic()

bundle = client.beta.organization.claude_tag.bundles.update(
    "capp_011CZkZjLP1cWxj5EtMmdgbq",
    instructions="Look for an open issue before you file one.",
)

print(bundle.instructions)
```

The returned object exposes the text as `bundle.instructions`.